**Should I write a filter that strips Claude Haiku 5.5 thinking blocks before a rollback sends traffic to Claude Haiku 4.5? I don't want a wave of failed requests.**

You don't need one to avoid errors. Claude Haiku 4.5 can't read thinking blocks produced by Claude Haiku 5.5, and the API deals with that itself: it drops those blocks from requests to Claude Haiku 4.5 and returns no error. Keep sending the conversation's whole history after the switch.

The thing to plan for is the missing reasoning. Once the blocks are dropped, Claude Haiku 4.5 continues the conversation without the thinking that Claude Haiku 5.5 did. Going the other way, from Claude Haiku 4.5 to Claude Haiku 5.5, the reasoning is kept.